Finance teams that need to classify a control deficiency, plan its remediation or test common types of control for SOX 404 compliance can find that material in a skill called audit-support. Anthropic publishes it within the finance plugin of the knowledge-work-plugins repository on GitHub. A warning comes with it: the skill assists with SOX compliance workflows without giving audit or legal advice, and qualified financial professionals should review any workpaper or assessment.